A product manager who wants Claude Cowork's help with specs, roadmap planning, user research synthesis, stakeholder updates, or following competitors can add one plugin that covers all of these: the Product Management plugin. Where an admin controls plugins, it may not be available yet. Someone in that position who wants a metrics narrative, meaning a written account of what moved in a metric and why, can skip the plugin step and run the prompt without it.